The build of a Go ferry-timetable chatbot stops at the line where its developer tries to configure the Claude client. He imported the main library and expected the settings for keys and headers to be in it.

In the Claude API Go SDK, client options have their own package, `"github.com/anthropics/anthropic-sdk-go/v2/option"`, which needs a second import. Each option is passed as an argument to `anthropic.NewClient`:

```go
import (
    "github.com/anthropics/anthropic-sdk-go/v2"
    "github.com/anthropics/anthropic-sdk-go/v2/option"
)

keyClient := anthropic.NewClient(option.WithAPIKey("your-api-key"))

headerClient := anthropic.NewClient(option.WithHeader("anthropic-workspace-id", "wrkspc_..."))
```

`option.WithAPIKey` sets an explicit API key and is meant only for cases where a specific key must be injected; otherwise `anthropic.NewClient()` resolves credentials from the environment. `option.WithHeader` sets a header from a name and a value. The header shown here names a workspace, for a key that is not scoped to one workspace.